These `kubectl` and OpenSSL 3 commands put a Helm install of a Claude Enterprise MCP tunnel on the certificate from a certificate authority (CA) that setup added. They read `ca.crt` and `tls.crt` from the `mcp-tunnel` Secret, verify the pair, and restart the deployment. The first line overwrites any `ca.crt` in the current directory.

```bash
kubectl -n mcp-tunnel get secret mcp-tunnel -o jsonpath='{.data.ca\.crt}' | base64 -d > ca.crt
kubectl -n mcp-tunnel get secret mcp-tunnel -o jsonpath='{.data.tls\.crt}' | base64 -d |
  openssl verify -no-CApath -no-CAstore -CAfile ca.crt &&
  kubectl -n mcp-tunnel rollout restart deployment/mcp-tunnel &&
  kubectl -n mcp-tunnel rollout status deployment/mcp-tunnel
```

Continue only if the check prints `OK`; otherwise, revoke nothing. An install with another name uses that name wherever `mcp-tunnel` appears.